Having the Claude API drop outdated tool results or earlier thinking blocks on the server takes three pieces working together. The call goes to `/v1/messages`, the Messages API endpoint. It includes the field `context_management`. It also sends the beta header `context-management-2025-06-27`, which is required while the capability is in beta. Together these pieces switch on the feature called context editing, which trims conversation history as it grows so that irrelevant content does not weaken the model's focus.